**Q: If I give Claude's client-side fallback middleware an empty list of models, does it pick a sensible default to retry on?**

No, it retries nothing. On Claude Platform, client-side fallback (in beta) is the SDK middleware that resends a refused request to fallback models that you name. An empty fallback list turns that middleware off, and a refused request gets no second attempt.

Add at least one model to the list to get retries. This is also one of two things to inspect when the middleware appears to do nothing at all. The other is the method you call: only the beta Messages method, such as `client.beta.messages.create`, goes through the retry logic.